**Sharing a local folder with Claude Code project threads without a terminal**

You can let tasks from a Claude Code project, a public beta feature, run in a folder on your computer using only the Claude desktop app. Check that the machine has Claude Code v2.1.302 or later, and plan to leave the app open, since threads run there only while it is. Two settings do the job. The folder goes in the **Folders** list in settings, and either **Only start new sessions** or **Continue and start new sessions** gets selected in the Remote Control dropdown. A missing dropdown means connecting from a terminal instead.